**Q: Okay, total beginner question: with the Bright Data plugin in Claude Code, what do I type to get it to do things?**

Plain-language prompts are what the plugin's Claude marketplace listing suggests. Its examples include these:

```
Scrape https://example.com as markdown
Search Google for 'best hiking trails in Colorado'
Get the product details from this Amazon URL
Extract the Instagram profile data for @natgeo
```

The first fetches a webpage as clean text, and the second returns structured search results. The last two pull structured data from supported platforms. The Bright Data listing counts 40+ such websites, among them Amazon, LinkedIn, Instagram, TikTok, YouTube, Facebook and Reddit.